**Q: Is there anywhere I can read CLAUDE.md files that people actually use, instead of made-up samples?**

Yes. The GitHub repository anthropics/claude-code-playground has a directory for this, `claude-code/claude-md/`. It collects real `CLAUDE.md` files that people on the team use with Claude Code, and it gives each file a folder of its own, so one folder corresponds to one `CLAUDE.md`. The directory sits under `claude-code/`, which documents how team members configure Claude Code, alongside `hooks/`, `settings/`, `workflows/` and `mods/`. Keep one caveat in mind while browsing: the repository describes these entries as "personal setups shared as-is, not recommendations." They show what particular people do, and the repository does not present them as a standard to copy.